On his second week in an immunology group, Kwame notices colleagues asking Claude about past experiments and getting summaries with links into Benchling. He has his own Benchling login and wants the same ability in his Claude account.

What they use is the Benchling integration, a remote connector between Claude and the Benchling R&D platform. An individual Claude user connects it in three steps:

1. Navigate to Settings > Connectors.
2. Click "Connect".
3. Follow the instructions to authenticate with a Benchling account.

After that, Kwame's results follow the access permissions already set in Benchling, so he sees only the data he is meant to see. The integration is available to Benchling customers with Benchling AI (Deep Research) and Benchling remote MCP enabled for their tenant and with V3 API access, including the AI Agents endpoint.